# Worked example: tracing caption messages through React state

The partner-built Zoom plugin in anthropics/knowledge-work-plugins includes a React component, `LiveTranscription`, for live captions in the Zoom Video SDK for Web. It keeps final captions in a state array named `transcriptions` and interim (still changing) captions in `interimMap`, created with `useState(new Map<string, TranscriptionEntry>())`. This handler receives each `caption-message` payload:

```typescript
const handleCaption = (payload: any) => {
  const { userId, displayName, text, done, source, timestamp } = payload;
  const key = `${userId}-${source}`;

  if (done) {
    interimMap.delete(key);
    setTranscriptions(prev => [...prev, {
      displayName, text, timestamp, isFinal: true, source,
    }]);
  } else {
    interimMap.set(key, {
      displayName, text, timestamp, isFinal: false, source,
    });
    // Force re-render
    setTranscriptions(prev => [...prev]);
  }
};
```

Suppose one participant speaks and three messages arrive with the same `userId` and the source `'caption'`.

**Message 1, `done` false.** The handler stores an entry with `isFinal: false` under the key. It then copies the array with `setTranscriptions(prev => [...prev])`, which forces a re-render.

**Message 2, `done` false.** The key matches, so the new entry replaces the old one. That speaker and source pair still has exactly one interim entry.

**Message 3, `done` true.** The key is deleted from the Map, and an entry with `isFinal: true` is appended to `transcriptions`.

A second speaker, or the same speaker with the source `'translation'`, would produce a different key and therefore a separate interim entry.

At render time the two stores are joined and put in timestamp order, earliest first:

```typescript
const allTranscriptions = [
  ...transcriptions,
  ...Array.from(interimMap.values()),
].sort((a, b) => a.timestamp - b.timestamp);
```